# The Slack Channels endpoints for Claude Tag: an overview

The Claude API includes a beta group of organization-level endpoints for managing Slack channels in Claude Tag. A channel that has been "set up" for Claude Tag has an identifier, written `{id}` in the paths below, and can store settings of its own. The group has five operations:

| Operation | Method | Path |
|---|---|---|
| Set Up | POST | `/v1/organizations/claude_tag/slack_channels` |
| List | GET | `/v1/organizations/claude_tag/slack_channels` |
| Get | GET | `/v1/organizations/claude_tag/slack_channels/{id}` |
| Update | POST | `/v1/organizations/claude_tag/slack_channels/{id}` |
| Remove | DELETE | `/v1/organizations/claude_tag/slack_channels/{id}` |

List covers one Slack workspace per request and orders its results by `created_at`, newest first. Only channels that are set up appear in it. Slack itself holds the full list of a workspace's channels, so a channel that is not set up is absent from the response.

Update changes a channel's stored settings and is partial. A setting that the request leaves out keeps its value, and a setting sent as null is cleared, which makes the channel inherit it. The request succeeds or fails as a whole: one refused value means that no setting in the request is stored. A group direct message takes no settings, and updating one returns 400.

Remove works in two phases. The channel's stored settings and its Bundle Targets are deleted at once. Its sessions and their transcripts, its memory, its routines and the artifacts published from it are deleted afterward, in the background. Nothing that Remove deletes can be restored. The Slack channel itself and the messages in it stay as they were.